**Q: What does the Claude Agent SDK give me for research that a scripted pipeline doesn't? I already have an automation that runs search, then extract, then summarize.**

Your pipeline follows fixed steps whatever it finds along the way. The Claude Agent SDK lets you build agents that explore external systems autonomously, with no predefined workflow. A research agent built this way changes its strategy based on what turns up: it follows promising leads, synthesizes sources that conflict with one another, and judges when it has gathered enough to answer the question. That matters because the hard part of research usually isn't finding information. It's knowing what to look for next, given what you just discovered.